**Reviewing Claude's markup on a PDF in batches**

A person who wants highlights, notes and stamps added to a PDF, and wants to check them as they arrive, can have Claude move through the document one section at a time. Claude suggests and applies the markup, and each batch appears in a live viewer for the person to look over. In Anthropic's PDF Viewer plugin (anthropics/knowledge-work-plugins on GitHub), this workflow is started with:

```
/pdf-viewer:annotate
```